**Q: What am I supposed to have in hand when `/claude-api cost-optimize` finishes?**

Two things. The `/claude-api cost-optimize` workflow, a pass that cuts Claude API spend per completed task, closes with a pair of deliverables. The first is the cost profile and plan, which explains what was assumed, where your tokens go, and which levers (individual ways of lowering cost, such as prompt caching or batch processing) were picked or passed over. The second is the changes themselves, written as diffs that are either applied and measured or left as proposals. If nothing was worth changing, the second deliverable is the plain statement "no changes recommended".